While packing up a storage room, a hospital pharmacist finds dispensing logs, old x-rays and recordings of counseling sessions from a drug study, and asks whether these are part of the trial's original evidence. The NIH/FDA Phase 2 and 3 clinical trial protocol template in Anthropic's anthropics/healthcare repository counts all three as examples of source data, meaning records needed to reconstruct and evaluate a trial. Its list, which is explicitly not exhaustive, includes hospital records, clinical and office charts, laboratory notes, memoranda, participants' memory aids or evaluation checklists, pharmacy dispensing records, audio recordings of counseling sessions and recorded data from automated instruments. It also names copies or transcriptions certified after verification as accurate and complete, microfiches, photographic negatives, microfilm or magnetic media, x-rays, and participant files and records kept at the pharmacy, laboratories and medico-technical departments involved in the trial.